**What the three VPC Service Controls ingress rules allow for a Claude Tag Google Cloud identity**

A Google Cloud identity connection in Claude Tag lets Claude exchange a short-lived identity token at a workload identity pool and call Google Cloud APIs with the result. When a project involved is inside a VPC Service Controls perimeter that restricts the API, the perimeter needs an ingress rule, which admits a request from outside. Up to three rules are involved, and each leaves the finer decision to another control.

The rule for the token exchange covers `sts.googleapis.com` in the pool's project. Google requires it to allow any identity (`ANY_IDENTITY`), which means anyone can send a token to any workload identity pool in that project. The provider of each pool remains the control that accepts or refuses a token.

The second rule is needed only when the connection names a service account. It covers `iamcredentials.googleapis.com` in the service account's project and lets the federated identity ask for credentials for service accounts there. Asking does not guarantee receiving, because IAM determines which service accounts the identity can act as.

The third rule covers the API that Claude calls, such as `storage.googleapis.com`, in the project that holds the resource. The identity may call that API in the project, and its IAM roles determine what it can read or change. Where Google supports method restrictions, limiting the rule to specific methods allows less.

The second and third rules admit the identity from any network. Someone who steals the identity's credentials is therefore not stopped by the perimeter. For that reason, a service account that Claude acts as should have no keys created for it.